Two teammates at a game studio compare debug logs and find that different models vetted their commands, although both let Claude act without prompts. Marek wants to know why.

Claude Code's auto mode has a classifier model review actions, and the default is Claude Sonnet 5. Some sessions differ. The cases include these three, and when more than one matches, the first applies:

1. A session with an Anthropic-configured classifier model uses the configured model. The debug log shows which.
2. A session running on Claude Sonnet 4.6 uses Sonnet 4.6.
3. A session with `ANTHROPIC_DEFAULT_SONNET_MODEL` set uses the model in that variable, except that Claude Sonnet 5.5 or later, or Opus 5.5 or later, gives Sonnet 5.

Suppose Marek runs on Sonnet 4.6, also sets the variable, and has no Anthropic-configured model. His classifier is then Sonnet 4.6, because that case comes first.